**Giving a long plugin eval case enough room**

A Claude Code plugin eval case whose task takes many steps can reach the default limit of 10 turns. `claude plugin eval` logs that as a run error, and the score usually drops as a result. The fix is a generous value, up to 200, in the case's `max_turns` field. Elapsed time has a separate ceiling: each run gets 300 seconds of wall-clock time by default, which can be raised as far as 3600 through `timeout_seconds`. These evals require Claude Code v2.1.269 or later.